# Code review: a first draft of Claude Code managed settings

A platform engineer proposes this managed settings file, the admin-owned policy for Claude Code. The stated aims are to put the company plugin on every machine, restrict MCP servers, and hold engineers to assessed versions.

```json
{
  "allowManagedHooksOnly": true,
  "allowManagedMcpServersOnly": true,
  "strictKnownMarketplaces": [
    { "source": "github", "repo": "example-corp/approved-plugins" }
  ],
  "requiredMinimumVersion": "2.1.309"
}
```

**Blocking: MCP servers are not restricted.** `allowManagedMcpServersOnly` says that the managed allowlist is the only one that counts, but this draft contains no list. Without `allowedMcpServers` in managed settings, every server that passes the denylist loads. The two keys work as a pair to govern servers added by engineers, projects and plugins, so add:

```json
"allowedMcpServers": [
  { "serverUrl": "https://deploy.example.com/*" }
]
```

**Blocking: the plugin will not arrive.** `strictKnownMarketplaces` limits which plugins may be installed, and it registers nothing. The file also needs `extraKnownMarketplaces` to register the marketplace on each machine and `enabledPlugins` to name what gets installed and enabled from it. Because the draft sets `allowManagedHooksOnly`, those two keys are also what keep the plugin's hooks running.

**Blocking: the version range is open at the top.** `requiredMinimumVersion` stops Claude Code from starting below 2.1.309, while anything newer still starts. Holding engineers to assessed versions takes `requiredMaximumVersion` as well.

**Suggestion: plan to move the floor.** Later Claude Code releases have closed further gaps in how managed settings are enforced, so the minimum should go up each time the organization approves a newer build.

**Suggestion: consider account plugins.** If plugins that an engineer enabled on claude.ai should stay out of Claude Code, add `"syncClaudeAiPlugins": false`, which prevents them from being downloaded and loaded.